**Q: How many ways are there to connect Google to Claude Tag?**

Two, and both start in Claude Tag's **Add a connector** dialog. The first is Google sign-in, which you reach by picking the **Google Drive**, **Google Calendar**, or **Gmail** entry. The second is a GCP service-account key, which has no Google-named entry; you pick **Custom connector** for it.

Whichever route you take, Claude Tag creates the same two things: a credential for Claude, and an allowed-websites rule covering the Google hosts that the connector uses.